Teams that collaborate in Slack can ask Claude for help right where they talk: a person tags Claude in a thread, and the assistance is available in that channel or thread. The product behind this is Claude Tag. It is the pick when the need is working together as a team, getting ready for a meeting, or a fast answer that accounts for the surrounding discussion. Context can flow the other way too, from Slack into a user's conversations with Claude.